A fresh sandbox is what every Claude API request with the code execution tool gets unless the developer says otherwise. To have a second request run where the first one did, the application passes back the container ID from the earlier response. That ID isn't one of the content blocks. It sits at the top level of the response, as the `id` of the `container` object.